**Event IDs as the key for running each call once**

A call's event ID is what a Claude Managed Agents client uses to avoid duplicate work in a session with async tools. The same call can be listed by several idle events, including after the client has started it. The client writes the event ID down before starting the call and writes the result down before sending it. Both records go into storage that outlives the client, so an in-memory set alone does not cover a restart.